**Letting a Python signature serve as the tool's schema**

Claude needs an input schema that describes the arguments of each tool. With `client.messages.create` and a hand-written loop, that schema is an `input_schema` dictionary kept apart from the code that does the work. With the tool runner in the Anthropic Python SDK's beta namespace, the function signature supplies the schema, and the function itself becomes the tool that gets run. The helper responsible is the `@beta_tool` decorator, imported from `anthropic`.

```python
import json
from anthropic import beta_tool

@beta_tool
def create_calendar_event(title: str, start: str, end: str) -> str:
    """Create a calendar event.

    Args:
        title: Event title.
        start: Start time in ISO 8601 format.
        end: End time in ISO 8601 format.
    """
    return json.dumps({"event_id": "evt_123", "status": "created", "title": title})
```